Callum's tool writes chapter-by-chapter commentary for a book club newsletter. He arranged for the book's text to be reused between requests, the usage numbers confirm the reuse, and yet editors still wait several seconds for each commentary.

What he set up is prompt caching in the Claude API: content marked with `"cache_control": {"type": "ephemeral"}` is stored and then read by later requests. Caching only affects input processing time. It does not affect the time Claude takes to generate a response. The Claude Cookbook tutorial on prompt caching (August 14, 2024, run on `claude-sonnet-4-5`) attributed most of the latency remaining after cache setup to generating the output.

If `cache_read_input_tokens` in the response's `usage` already covers the book, Callum should look at `output_tokens` next. To see the caching gain by itself, he can ask for a short output, such as the book's title, which keeps generation time low.